A developer testing a skill for Anthropic's small-business plugin in Cowork sees the same CRM listed twice, once under the owner's account and once under the plugin's name. He has to decide which to call, and whether the owner must choose between them.

The plugin's `shared/connector-neutrality.md` says "Identity is the product, not the registration": `small-business:<name>` and `<name>` are one connector. A skill calls whichever entry is authorized and never calls both. If both are authorized, it uses the owner's account-level entry, because that entry already has consent and survives a plugin uninstall.

The owner is not asked to choose. The source-of-record question, in which an owner names the one connector that supplies a figure such as a revenue total, is for two vendors in a category, like two ledgers or two CRMs. Two registrations of one vendor never trigger it.